Update Bundle Repositories is the Claude Tag endpoint in Anthropic's beta organization API that replaces the GitHub repositories a Bundle grants Claude write access or read-only access to.

```
POST /v1/organizations/claude_tag/bundles/{bundle_id}/repositories
```

A list left out is unchanged, and null or an empty list clears it. To move a repository from one list to the other, the caller sends both lists. An entry that the list does not already hold must be available to the organization.